To help leaders at financial firms chart their Claude rollout, Anthropic put together a practical deployment guide for the industry. Readers get coverage of each Claude product, the pre-built finance agent reference architectures Anthropic has shipped, examples from customers, and a three-phase adoption playbook. The guide was introduced on May 5, 2026, in an Anthropic article titled "Deploying Claude across financial services."